**Q: How big will a coordinate grid be on a worksheet from the `k12-lesson-plan-creation` skill, and will it survive the photocopier?**

The skill's `rendering/claude-artifact.md`, in Anthropic's anthropics/k12-teacher-skills repository, requires grid cells to be square and at least a quarter inch, so a grid running from −8 to 8 needs about 4 inches. Math figures are drawn in black on white so that they photocopy. The same file sets two further rules for figures that students work on. A number line that students mark runs most of the page's width, and any figure that students plot or mark on is drawn blank.